**New to Rust here. I typed `use anthropic::platforms::vertex;` to reach Claude on Google Cloud, but what else is involved in setting up that client?**

The import goes together with a Cargo feature, an optional part of a crate that you switch on. The Anthropic Rust SDK (in beta) has a client for each cloud platform, and using any of them takes two steps: turn on that platform's feature, then import its module from `anthropic::platforms`. For Claude Models on Google Cloud (Google managed), the feature is `vertex`:

```bash
cargo add anthropic --features vertex
```

Then build the client with your region and project:

```rust
use anthropic::platforms::vertex;

let client = vertex::ClientBuilder::from_env()
    .region("global")
    .project("my-project")
    .build()?;
```